**Moving custom MCP servers from Claude Code Action v0.x to v1.0**

Custom MCP servers in a v0.x workflow were defined as JSON under the action's `mcp_config` input. After migration to Claude Code Action v1.0, the configuration travels as a CLI argument, and there are two ways to supply it. One points to a file:

```yaml
- uses: anthropics/claude-code-action@v1
  with:
    claude_args: |
      --mcp-config /path/to/mcp-config.json
```

The other puts the JSON inline in single quotes, for example `'{"mcpServers": {"custom-server": {"command": "npx", "args": ["-y", "@example/server"]}}}'`. Both forms use the same `claude_args` flag, `--mcp-config`.